Enable API Key (`POST /v1/organizations/api_keys/{api_key_id}/enable`) in the Claude API returns an `APIKey` object when the call succeeds with HTTP 200. In the example response, `type` is `"api_key"` and `status` is `"active"`, alongside nine other fields:

```json
{
  "id": "apikey_01BcDeFgHjKmNpQrStUvWxYz",
  "created_at": "2024-10-30T23:58:27.427722Z",
  "created_by": {
    "id": "user_01WxYzAbCdEfGhJkMnPqRsTu",
    "type": "user"
  },
  "expires_at": "2024-10-30T23:58:27.427722Z",
  "key_type": "user",
  "name": "Developer Key",
  "partial_key_hint": "sk-ant-api03-R2D...igAA",
  "principal": {
    "type": "user_actor",
    "user_id": "user_01WxYzAbCdEfGhJkMnPqRsTu"
  },
  "scope": {
    "type": "workspace",
    "workspace_id": "wrkspc_01AbCdEfGhJkLmNpQrStUvWx"
  },
  "status": "active",
  "type": "api_key"
}
```